Printed tool definitions, complete with descriptions and input schemas, are the sign that the Python MCP client in the Claude Academy course "Introduction to Model Context Protocol" can reach its Model Context Protocol (MCP) server. To get that output, a developer makes the test harness at the bottom of the client file call the custom `MCPClient` class's `list_tools()` method:

```python
async with MCPClient(
    command="uv", args=["run", "mcp_server.py"]
) as client:
    result = await client.list_tools()
    print(result)
```

The client file is then executed directly with this command:

```
uv run mcp_client.py
```